**Reading a freshly created `external_storage` record**

`external_storage` is the `type` of the object that the Claude Admin API returns after you register a bucket for customer-owned storage in Enterprise Frontier Safeguards (EFS, beta). In that response, `status.type` reads `pending_configuration` and `setup_template_version` is `null`. The `id` begins with `estrg_` and should be saved, because subsequent setup steps use it. These fields look like this, with the others omitted:

```json
{
  "type": "external_storage",
  "id": "estrg_01SDCCSbTxrXDpWc1phhtcfK",
  "status": {
    "type": "pending_configuration"
  },
  "setup_template_version": null
}
```